`scim_directory_sync_actor` has three key fields in the Claude Compliance API Activity Feed: `workos_event_id`, `directory_id` and `idp_connection_type`. The last is nullable, with example values `OktaSCIMV2` and `AzureSCIMV2`. An activity gets this `actor.type` when an identity provider, such as Okta, Microsoft Entra ID or JumpCloud, pushed the change through SCIM directory sync.